**Q: After updating Claude Desktop (our company runs a third-party deployment), my Code sessions look different. Permission prompts are inline now and there's a box at the bottom. Is that intended?**

It is. Claude Desktop v3.1623.0 (2026-10-20) added several conversation features to Code tab sessions in third-party (3P) deployments. Sessions gained Claude's plan and a next-step box at the end of a turn, along with suggested next actions. Permission requests, questions and suggested tasks began to appear in the conversation itself.

The same release added `/btw` side chats, which open in a pane. The plan box, the `/btw` pane and in-conversation permission requests had shipped outside third-party deployments in v2.42304.0 on 2026-10-15.